**Q: To find out what images are embedded in a PDF, I have to extract them all first and look, right?**

No, pdfimages can report on them without extracting anything. pdfimages is the poppler-utils tool for images embedded in a PDF, and its `-list` option prints image info only. When you do want the files, the pdf skill's REFERENCE.md in Anthropic's anthropics/skills repository offers two extraction commands. It gives `-all` for extracting images in their original format, and `-j -p` for extracting all embedded images with metadata.

```bash
# List image info without extracting
pdfimages -list document.pdf

# Extract images in their original format
pdfimages -all document.pdf images/img

# Extract all embedded images with metadata
pdfimages -j -p document.pdf page_images
```